**What else can a single Claude tool definition hold?**

Beyond the `name`, `description` and `input_schema` that describe a user-defined tool, a definition sent in a Claude API request has room for further properties that a developer adds by choice. They are available on any single tool definition. Among them are `strict`, `allowed_callers`, `cache_control` and `defer_loading`.